**Q: What does Claude for Healthcare offer for prior authorizations, trial design and contract review?**

Each of those has its own skill in the Claude for Healthcare plugin.

For prior authorizations, prior-auth automates payer review of prior authorization (PA) requests, so it addresses the payer's side of the process. For trial design, clinical-trial-protocol generates clinical trial protocols, and it covers both medical devices and drugs. For contract work, the contracts skill answers a question across a corpus of contract documents and supplies verified citations with the answer.

All three are among the ten skills in the plugin, which is published in the anthropics/healthcare GitHub repository and installed as `healthcare@healthcare`.